**The first line of an app tool's `description`**

The `description` of an app tool reaches Claude in two stages. When Claude lists the tools of an MCP App's view, it gets each tool's name plus the first line of the description, up to 200 characters. The remainder arrives when Claude looks up that tool. Write the first line so that Claude can understand it without the rest:

```ts
description:
  "Add an item to the shopping list that is open in this view.\n" +
  "Pass the item's name as a string."
```